**From failure mode to summary section**

An agent resuming from a summary can fail in predictable ways, and Anthropic pairs each with a heading. Drifting off task is countered by User Instructions; rebuilding a repeated workflow from scratch, by Task Template; breaking known restrictions, by Constraints and Rules. Losing track of past work falls to Actions Taken, repeating dead ends to Errors and Fixes, and restarting or skipping items to Progress Tracking. Uncertainty about where to resume is settled by Current State and Next Step. These headings make up `COMPACT_PROMPT` in "Best practices for computer and browser use with Claude" (May 13, 2026).